`rateChatsEnabled` ("Rate chats") is a boolean managed-configuration key in Claude Desktop on 3P (third-party deployments), available since version 20.10192.0. It lets users rate Claude's responses in the Claude tab and sends that feedback to your OpenTelemetry collector. Each rating goes out as `custom3p_reply_rated` and names the user as other events do. What the user typed in the rating is sent whatever `otlpContentCapture` says. Rating is unavailable when `otlpDesktopLogLevel` is `off`.